Thirteen topics make up the agenda a company sends local counsel before hiring in a new country. They begin with entity and engagement structure, employment contract requirements and termination. Next come mandatory benefits and employer contributions, restrictive covenants, employee representation, data protection and work authorization. Industry-specific rules, contractor risk, equity/incentive compensation and Day 1 compliance follow. The final topic covers the top 2-3 surprises for US companies hiring there for the first time and recent changes a US team might have missed. This list is the briefing request in the international-expansion skill of Anthropic's employment-legal plugin.